A freelance designer has taken on a bakery as a client and wants its colors, fonts and logo without opening the website's stylesheets by hand. The QuickDesign CLI (`@quickdesign/cli`, whose README sits in the quickdesign folder of the anthropics/claude-plugins-community repository) has two `brand` commands for this.

`scrape` runs synchronously and returns colors, fonts, logo and description. When she also needs voice, audience and offer, `dna` runs the full Brand DNA extraction via Claude, streamed over SSE (server-sent events). By default it prints only the final JSON. Adding `--output events` instead emits every frame as NDJSON, one JSON object per line, a format meant for agents.

```bash
quickdesign brand scrape <url>
quickdesign brand dna <url>
quickdesign brand dna <url> --output events
```